Before writing a line of a furniture retailer's support bot, a developer sketches the files and wonders which piece should own the API client and which should remember the conversation. Anthropic's customer support agent guide gives the client to a `ChatBot` class in `chatbot.py`, which encapsulates the interactions with the Anthropic Python SDK and keeps history in `session_state.messages`.

```python
from anthropic import Anthropic
from dotenv import load_dotenv

load_dotenv()


class ChatBot:
    def __init__(self, session_state):
        self.anthropic = Anthropic()
        self.session_state = session_state

    def generate_message(self, messages, max_tokens):
        ...  # calls the API

    def process_user_input(self, user_input):
        ...  # processes each incoming user input
```

`load_dotenv()` runs before `Anthropic()` creates the client. Of the two main methods, `generate_message` calls Claude (`claude-opus-5-6` in the example), and `process_user_input` handles each message a shopper sends, appending turns to the history. The example's Streamlit interface is Python only, but this class can be ported to any language.